**Finding the slow-tail number for each configuration**

Suppose the target for a Claude API app is its 95th-percentile wait, and two configurations need ranking on it. The hill-climb report will not answer, since what it lists for latency is a mean. The developer gathers each configuration's per-task timings, computes the 95th percentile over them, and compares those values. The same applies to any other percentile that was selected. The per-task rows needed for the calculation are in `results.jsonl`.